**What happens if I schedule compaction at the very start or the very end of a run? I drive the loop with `next_message`.**

Both edges are handled in the Anthropic Ruby SDK's beta tool runner with the `compact-2026-09-04` beta. Calling `#compact_before_next_turn` before the first request makes the compaction the first request, unless a turn is paused. Calling it on the last turn makes the runner compact and then stop.

With `#next_message` there is one extra step, because it only returns the last message once the run has finished. To compact after that final message, schedule the compaction and then ask for one more message:

```ruby
runner.compact_before_next_turn
compaction = runner.next_message
```